A practice that serves several clients needs each client's or matter's context kept apart from the rest. Anthropic's claude-for-legal IP Counsel Plugin (`ip-legal`) handles this with separate workspaces that prevent context from leaking across matters. Creating such a workspace, listing the existing ones, switching between them and closing one are the functions of the skill called matter-workspace.